**Q: I listed Slack channels through the Claude Tag API and got far fewer than our workspace really has. Is the list broken?**

The list is working as designed. The Claude Tag API (beta, Claude Enterprise organizations only) knows about a channel or workspace only once it is "set up", meaning that Claude Tag holds a settings record for it. Until that record exists, the channel has no ID in the API and doesn't show up in the API's lists.

So List Slack Channels tells you which channels have a Claude Tag record, which may be a subset of the workspace's channels. The complete inventory of a workspace's channels lives in Slack. If you need every channel, get it from Slack.